**Entries in a pinned `tools` array**

Each entry in the `tools` array of an `mcp_toolset`, the pinned copy of a Model Context Protocol (MCP) server's tools in the Messages API's MCP connector, holds three fields: `name`, `description` and `input_schema`. The `name` is written as the server lists it, without the server name. Pinning requires the `mcp-client-2026-09-15` or `mcp-client-2026-11-21` beta header.

```json
{
  "name": "echo",
  "description": "Returns the text it receives.",
  "input_schema": {
    "type": "object",
    "properties": { "text": { "type": "string" } },
    "required": ["text"]
  }
}
```